# Minutes: architecture review of the report-writing agent

**Topic:** whether to take the agent off the Claude Agent SDK and onto Claude Managed Agents (beta, header `managed-agents-2026-04-01`). The team uses Python and the Claude API; it was noted that parts of the migration path don't apply as written on Amazon Bedrock.

**1. Hosting.** Priya summarized the central difference. Today the agent lives in a worker process that the team operates. Under Managed Agents, it would run in Anthropic's infrastructure. Agents, tools and sessions are concepts on both sides, so most of the effort is matching SDK configuration objects to API-side equivalents.

**2. Can the worker be retired?** Marek asked this, and the answer was no. The built-in tools, which now act on the worker's filesystem, would be enabled with `{"type": "agent_toolset_20260401"}` and execute in the session sandbox against `/workspace`. The team's custom `lookup_sales` function would still execute in a process the team runs.

**3. MCP servers.** The current `mcp_servers` option holds both the configuration and the authentication. These separate: the agent definition declares the servers, and a vault on the session supplies the credentials.

**4. Releases.** `ClaudeAgentOptions(...)` is constructed on each run, so configuration travels with the code. After one `client.beta.agents.create(...)` call, the server persists the definition and issues a new version for each update that changes it. Lena pointed out that pinning sessions to a version gives promotion and rollback without a deploy.

**Actions**
- Marek: keep a client process in the plan for `lookup_sales`.
- Priya: list each MCP server and the credentials its vault needs.
- Lena: decide where the pinned agent version is recorded.